# Briefing: The Zoom Plugin's Preflight Runbook for Video SDK on Unity

Anthropic's knowledge-work-plugins repository on GitHub includes a partner-built Zoom plugin, a Claude plugin for planning, building and debugging Zoom integrations. One of its files, `skills/video-sdk/unity/RUNBOOK.md`, is titled "Video SDK Unity 5-Minute Preflight Runbook". It is meant to be used before deep debugging of a Zoom Video SDK integration built in Unity.

**Status of the file.** The runbook calls itself an operational convention that is recommended. It is not a required skill file, and the skill's entrypoint is `SKILL.md`.

**A warning about names.** SDK and API names can drift from one version to another, the runbook says, so the current names should be validated against the docs or raw docs before release.

**First check: the integration surface.** The runbook starts by having the developer confirm that the project is a Video SDK custom session flow for Unity and not a Meeting SDK integration. The UI and the app's state should be driven by session events rather than meeting semantics. It adds that wrapper platforms require JS/native bridge synchronization checks.

**Second check: credentials.** Three things have to be in place:

- The Video SDK app credentials, meaning the SDK Key and Secret, stored server-side.
- A session JWT (JSON Web Token) generated by the backend.
- The session fields `sessionName`, `userName` and role type, resolved before the join.

Later checks in the same file cover lifecycle order, event and state handling, cleanup and upgrades, quick probes, and a fast decision tree for common failures.